**Preflight checklist: before you send `thread` to a Slack channel**

In Claude Tag, the `thread` reply mode makes Claude start a session in a thread under each new top-level message from a workspace member, although some messages don't start one. Run through these questions before writing it with the Claude Tag API (beta; Claude Enterprise organizations only).

- [ ] **Does the organization have the mode?** `thread` might not be available to it at all.
- [ ] **Has Claude been used in this channel?** If not, `thread` is out, and setting the channel up in the same request doesn't change that.
- [ ] **Was the channel started from another channel?** That makes it a code channel, where `thread` is never offered.
- [ ] **Is it shared?** Sharing with another organization or across workspaces rules `thread` out.
- [ ] **Can the channel store a reply mode in the first place?** Some can't, which can include one stored under an Enterprise Grid's ID. Any value except `null` gets `400` there, and the mode people choose in Slack stays in charge.
- [ ] **Is the value an object with a known `type`?** The string `"thread"`, an object missing `type`, and an unrecognized `type` each return `400`.

A correctly shaped update body looks like this:

```json
{"settings": {"reply_mode": {"type": "thread"}}}
```

**Reading a refusal.** A refused update comes back as `400` with no `error_code`, so the code can't tell you which check failed; go back through the list. When the refused request also set the channel up, the `error_code` is `slack_channel_set_up_settings_refused`.